**An egress file and a renamed project**

Consider a self-hosted Claude Managed Agents stack on Docker Compose that adds `docker-compose.egress.yml` and runs under its own project name. Before restarting it to turn on the Files API (preview), the terminal needs two exports. The custom name goes in `COMPOSE_PROJECT_NAME`. The complete file list, with the base `docker-compose.yml` and any `docker-compose.override.yml` written out as well, goes in `COMPOSE_FILE`. Without an override file, that is `export COMPOSE_FILE=docker-compose.yml:docker-compose.egress.yml`.